**Worked example: from an email thread to a scheduled meeting in Claude**

Priya has authenticated with her Google account and uses Claude's Gmail and Google Calendar connectors with default approval settings, outside Auto mode. She writes: "Find Sam's email about the launch review, pick a time that works for Sam and me, and reply to confirm."

1. **Tool selection.** Priya names no tools. Claude automatically detects that the request needs Gmail and Calendar.

2. **Finding the thread.** The Gmail connector searches and reads email from a natural language query. Sam's message has a PDF attached. Claude can access the attachment's metadata but not its content, so the PDF's text is unavailable through Gmail.

3. **Finding a time.** The Calendar connector finds mutual availability across attendees and can view shared calendars that Priya has access to. Claude mirrors her existing Google permissions, reaches only the account she connected, and retrieves the minimum information the request needs.

4. **Checking sources.** Claude's response cites the emails and calendar events it used, with links to the originals when available.

5. **Acting.** By default, each action taken on Priya's behalf needs her explicit approval. Claude drafts the reply and asks before sending it, and creating the event also waits for her approval. On a Team or Enterprise plan, owners would decide whether she could allow such actions to run without asking each time.

Later she could ask Claude to make the meeting recurring, change its attendee list, update or delete the event, or answer another invitation as accepted, declined, or tentative.